**Q: Set up a project in Cowork, can't find it in Claude Code. Why?**

It's most likely a classic project, and classic projects aren't available in Claude Code. Classic projects are the workspaces that work the same way in Claude Cowork and in Claude, each with its own files, context, instructions, and memory.

There is also a new version of projects, which is in beta. That version does work in Claude Code, but only where it's turned on. Before relying on it with a team, note one limit: projects on the new version can't be shared, whereas classic projects can be shared on Team and Enterprise plans.